`work.secret` should be forwarded on every item-handler call in a Claude Managed Agents self-hosted drain loop. It is the work item's per-session credential, and it lets the worker mount the memory stores attached to the session. The argument name depends on the SDK:

- Python `handle_item`: `work_secret=work.secret`
- TypeScript `handleItem`: `workSecret: work.secret`
- Go `HandleItemOptions`: `WorkSecret: item.Secret`

When the loop leaves it out, sessions that have memory stores fail at claim time. Never write the secret to logs.